At month's end, a lumber yard sends Kwame, a cabinetmaker, a single page listing everything he still owes. He asks whether that page can simply be entered into his books line by line to save time.

Under the ap-processor skill in Anthropic's Small Business plugin, the answer is no. That page is a vendor statement, which is a list of open invoices. The skill classes a statement as a reconciliation tool rather than a bill, and it gives Claude a two-part rule: use the statement to find missing invoices, and never use it to create entries.

For Kwame, the statement serves as a checklist. If it lists an invoice that he has no copy of, the statement has revealed a missing invoice, but the statement line itself does not become an entry in his ledger.